A finance analyst at an e-learning company opens a Claude usage report grouped by course. Some usage appears under a course's old label and some has no label, so she asks the developer whether the labeling script is broken.

The labels are project tags, a beta feature managed through the Claude Admin API (header `ce-project-tags-2026-10-09`). The first question is timing. If the project tag was changed recently, check the report again later. When the change isn't recent, three causes can explain a previous value or a missing one:

* The usage came before the tag.
* The usage has no project.
* The project was upgraded.

The developer compares the dates of the usage with the date the tag was set, checks whether the unlabeled usage belongs to any project, and finds out whether the affected projects were upgraded.